**No TRES rollup rule without validation and approval**

Explicit approval from the user has to come before Claude calls the mutation that creates TRES Finance rollup rules. Ahead of that decision, the user receives an HTML report together with a proposal table, the reasoning behind every proposed rule, and a short conversational summary. None of it is presented until the proposals have gone through the validation step called the Step 2.5 rollup_review gate. These requirements are written into tres-rollup-rules, a skill of the TRES Finance plugin for Claude Code.